**My Claude Agent SDK agent wrote a plan with `permission_mode="plan"` and then just quit. I assumed it would carry on and run the plan. Is it broken?**

Nothing is broken. In plan mode, a Claude Agent SDK agent creates a plan and stops without executing any actions, so running the plan is a separate step that you trigger.

1. Review the saved plan. The Claude Cookbook chief of staff notebook (Python) stores its plans as `chief_of_staff_agent/plans/plan_*.md`.
2. If the plan is approved, send a new query with `continue_conversation=True` and remove `permission_mode="plan"`.

Make both changes in the second step. If `permission_mode="plan"` stays in your `ClaudeAgentOptions`, the agent is still in plan mode, where it plans and does not act.